An open-source maintainer wants Claude Code to look over a contributor's pull request for real bugs, and he would like the findings to appear next to the code on GitHub, where the contributor will read them.

The command for this is `/code-review`, which arrived in Claude Code 2.1.147 as a rename of `/simplify`. It reports correctness bugs at an effort level that the user chooses:

```
/code-review high
```

Passing `--comment` posts the findings as inline GitHub PR comments:

```
/code-review --comment
```

The rename also changed what the command did. The old cleanup-and-fix behavior of `/simplify` was removed in 2.1.147, so in that release the command reported problems instead of tidying the code. Applying findings to the working tree came later, with `/code-review --fix` in version 2.1.152.